`claude --help` began listing five more commands in Claude Code 2.1.251: `attach`, `logs`, `stop`, `respawn`, and `rm`. That release also reworded what `--resume` says when the session in question is a background session that is still running. The message now names the exact command, in this form:

```bash
claude attach <id>
```